While reviewing a pull request, a contractor named Tomás notices that the fixed names for message handlers look old. His colleague says she copied them straight from the Zoom Virtual Agent iOS sample, and Tomás wants to know whether she picked up something unusual or whether the sample really reads that way.

The Zoom plugin, which is partner-built and lives in Anthropic's knowledge-work-plugins GitHub repository, records this in the iOS reference map of its Virtual Agent skill. One of its observed sample patterns says: "Message handler constants in sample code still use legacy naming." The older names therefore come from the sample code itself. To compare them with Zoom's documentation, Tomás can open the JavaScript events page that the same map lists as a core doc: https://developers.zoom.us/docs/virtual-agent/ios/javascript-events/